**Q: If my Claude Code verification skill runs the tests and everything comes back green, why bother with the diff? Green means the code works.**

Green only tells you that the tests, as they now stand, pass. A test can be quietly loosened so that it passes no matter what the code does, and in that case the suite looks healthy while checking very little. That is why a passing run isn't enough for a verification skill, the skill that checks Claude's finished changes. It also reads the diff and confirms that no test was weakened to get the pass. The test run and the diff check both feed into the pass-or-fail report, which comes with evidence attached.